When a CA (certificate authority) for an MCP tunnel in Claude Enterprise is not in use, it can be revoked. Likewise, an operator can run the tunnel stack's setup component, `setup`, another time after its first run. These two corrective actions, the repeat run of setup and the revocation of an unused CA, are grouped together under the name Setup repairs.